While Claude Code works on her mobile app, Leila spots a notice reading `PreToolUse:Bash hook failed` with the words `something broke` underneath. She assumes her team's safety script stepped in and the command was stopped.

It was not. A `PreToolUse` hook is a handler that runs before a tool call, and a `PreToolUse:<tool> hook failed` notice with the hook's stderr under it means the hook did not stop that call. A Bash hook that prints `something broke` to stderr and exits with code 1 produces exactly what Leila saw.

If the stderr text under the notice is cut off, she can see the remainder by turning on debug logging and running the hook again. If the script was meant to refuse the command, it needs to finish with `exit 2`.